Dense PDFs, in Claude's PDF support, are files with many small-font pages, complex tables, or heavy graphics. Such files can use up the context window while still under the page limit. Large PDFs can also cause a request to fail below that limit, and uploading through the Files API does not rule this out. One remedy is to split the document into sections. For large files, downsampling embedded images can help too, because Claude processes each page as an image.